At a language school, a role-play simulator resends declined lines to a second Claude model using the developer's own function. The function copies every setting across unchanged, including the one for quick replies, whichever backup model happens to be configured.

Copying blindly is the flaw. When you write your own retry after a refusal on the Claude API, `speed` should stay in the request only if you have fast mode on the fallback model, the one receiving the retry. A retry that keeps it must also include any beta that fast mode needs. In every other case, delete `speed`, and the retry runs at standard speed.

The function should therefore decide per model. Platform matters for the beta too: on Claude Models on Google Cloud (Google managed), fast mode doesn't need `fast-mode-2026-02-01`, and that beta shouldn't be sent.